How often a sample of Claude API conversations sends thinking blocks back decides whether its clean result can be trusted. With thinking replayed on most turns, the prefix check was really exercised and an absence of drops is the result you want. With sparse or no replayed thinking, the measurement is broken, however good it looks. Apply this condition whenever a preserved-thinking run using `drop_block` reports zero dropped blocks.